Picture an order-lookup tool whose schema constrains an ID with a JSON Schema `pattern`, and one of its sample inputs breaks the schema. Most of the time a malformed sample triggers a 400 error from the Claude API. A schema with a `pattern` is one of the cases where the API doesn't perform the check, so Claude would see the bad sample instead. For that reason, each entry in a tool's `input_examples` should be validated against `input_schema` on the developer's side.